**Suspected intruder on a host with several tunnel installs**

A host or cluster may run installs belonging to more than one MCP tunnel. If you suspect that an intruder is inside it, handling only one of those tunnels leaves the response incomplete. Each Claude Enterprise tunnel with an install on that host or cluster needs its own compromise response, the procedure in which an Owner archives the tunnel and the engineer who runs the stack stops it before it is replaced.